**Q: New to this. For pulling session transcripts from Anthropic's Compliance API, we can keep the access key we already have, correct? And which permission applies?**

Correct. Anthropic's claude.com changelog says to use your existing Compliance Access Key, the key an organization already holds for the Compliance API, together with this scope:

```
read:compliance_user_data
```

That key and scope are what Anthropic names for retrieving transcripts through the Compliance API session endpoints. Those endpoints are generally available for Cowork and Claude Code sessions. The local session endpoints also return transcripts of Claude Science sessions and of Claude for Microsoft 365 sessions in Excel, PowerPoint, Word, and Outlook, in beta for Enterprise organizations.